**`client.messages.create` with the bash tool, in Python**

`client.messages.create` in the Anthropic Python SDK accepts the bash tool through its `tools` argument. The bash tool lets Claude request shell commands that the calling application runs. A minimal call needs a client, a model, `max_tokens`, the tool entry and a user message:

```python
client = anthropic.Anthropic()

response = client.messages.create(
    model="claude-opus-5-6",
    max_tokens=1024,
    tools=[{"type": "bash_20250124", "name": "bash"}],
    messages=[
        {"role": "user", "content": "List all Python files in the current directory."}
    ],
)
```

This request does not execute anything. Running whatever command comes back is the application's job.